**Five inference MDM keys added in Claude Desktop v19.9903.0**

Claude Desktop v19.9903.0 (2026-12-10) added five MDM keys, the names used for plist or registry deployment. All five have the type `string`:

- `inferenceAnthropicAwsRegion`: workspace region
- `inferenceAnthropicAwsWorkspaceId`: workspace ID
- `inferenceAnthropicAwsApiKey`: AWS API key
- `inferenceAnthropicGoogleCloudProjectId`: Google Cloud project ID
- `inferenceAnthropicGoogleCloudWorkspaceId`: Claude workspace ID

Non-MDM users and Bootstrap remote configuration write these settings in JSON under `inference`, where `<string>` marks the value to fill in:

```json
{
  "inference": {
    "region": "<string>",
    "workspace": "<string>",
    "credential": {
      "apiKey": "<string>"
    },
    "projectId": "<string>"
  }
}
```